When an AI vendor's contract never passes its commitments down to the companies it relies on, a proposed edit can close the gap with two duties. First, the Provider must ensure that third-party model providers, infrastructure providers or subprocessors carry obligations "no less protective than those set forth in this Agreement" on Customer Data, AI training, data retention or confidentiality. Second, the Provider is responsible for any breach of the Agreement that those third parties cause. A template redline with both duties is included in `vendor-ai-review`, a skill in Anthropic's claude-for-legal repository.